**How memory history works in the Claude API's memory stores (beta)**

A memory store in the Claude API holds memories, and each memory has a history. The unit of that history is the memory version, represented by the `BetaManagedAgentsMemoryVersion` object. A version is a single entry that records one change to a memory together with who made that change. Every change adds exactly one version, so a memory that has changed five times has had five versions written for it.

After a version is written, it is almost entirely fixed. Later changes to the memory add new versions and leave the earlier ones as they were. Redaction is the one exception: it is the only thing that can alter a version that already exists.

Ownership explains how long versions last. They belong to the memory store, not to the memory that they describe, so deleting a memory leaves its versions in place. Each version is kept for at least the version retention period, counted from the time it was written. That guarantee has one condition: it does not hold if the memory store itself is deleted.

The address of a version reflects the same ownership. The beta Retrieve a Memory Version endpoint nests versions under the store, and no memory ID appears in the path:

```
GET /v1/memory_stores/{memory_store_id}/memory_versions/{memory_version_id}
```

A call to this endpoint returns one `BetaManagedAgentsMemoryVersion` object, the single history entry named in the URL.